**My OAuth library wants me to fill in the URLs by hand. Which ones do I use to let people sign in with Claude?**

Signing in with Claude, currently in beta, publishes three endpoints in its discovery document, and all of them are on `auth.claude.com`:

| Discovery field | URL |
| --- | --- |
| `authorization_endpoint` | `https://auth.claude.com/oauth/authorize` |
| `pushed_authorization_request_endpoint` | `https://auth.claude.com/v1/oauth/par` |
| `token_endpoint` | `https://auth.claude.com/v1/oauth/token` |

Copy the paths carefully. The token endpoint and the pushed authorization request (PAR) endpoint both include `/v1/`, while the authorization endpoint is just `/oauth/authorize` with no version segment. The PAR endpoint matters only if you send your authorization parameters in a request body rather than in the query string of a standard authorization request.